Claude Code, when a member signs in with a Claude Console account, shows up in the Usage and Cost Analytics API (beta) with that member as the `actor`. The sign-in method doesn't change this. It changes only `api_key_id`. If Claude Code creates an API key at sign-in, the field holds that key's ID, and the key lives in the Claude Code workspace. After a sign-in without an API key, the field is `null`.